**Weird one: even our token counting call fails with a 400 after switching from Haiku 4.5 to `claude-sonnet-5-6`. It doesn't generate anything, so why would it care about `tool_choice: any`?**

The token counting endpoint applies the same rule as message creation. Claude Sonnet 5.6 doesn't support forced tool use, meaning a `tool_choice` of type `any` or `tool`, and both kinds of request get this 400:

```text
tool_choice: type "tool" and "any" are not supported for this model.
```

This is a breaking change for code coming from Claude Sonnet 5, Sonnet 4.6, Sonnet 4.5, Sonnet 4, Haiku 5.5 or Haiku 4.5. When searching your codebase, note that the field is `toolChoice` in Java and PHP and `ToolChoice` in C# and Go. Send type `auto` instead.